**I use a strict tool with the beta Claude Messages API, and one response ended with `schema_enforcement_failed`. The tool call in it looks fine to me. Can I run it anyway?**

Don't run it. A `stop_reason` of `"schema_enforcement_failed"` means the model's output didn't match the schema of your output format or strict tool. The right handling is to discard the response and not run its tool calls, and that includes calls that appear valid when you read them.

For an agent loop, this means checking `stop_reason` before executing anything from the response. A value of `"tool_use"` says the model called one or more tools, while `"schema_enforcement_failed"` says the response should be thrown away. The `stop_details` field has a type of the same name for this case.